# How to Write the Browser Script of an MCP App

An MCP App is interactive UI that your MCP server renders inside a Claude conversation. Its HTML loads a small JavaScript client, `App`, from the MCP Apps SDK to talk to the host. These steps follow the quickstart's dice view for the `roll_dice` tool.

1. **Load the client without a bundler.** Inside `<script type="module">`, import the prebuilt bundle from unpkg. Keep the version in the URL identical to your installed `@modelcontextprotocol/ext-apps`, here 1.7.5. The resource's CSP must also list `https://unpkg.com` in `resourceDomains`, and for production you serve the script from your own origin or bundle it.
2. **Create the app** with a name and version.
3. **Remember the input.** `ontoolinput` is given the `arguments` of the tool call.
4. **Draw the output.** `ontoolresult` is given the result that the host pushes, with `structuredContent` and `content`. Prefer the former, and fall back to the first text block.
5. **Wire the button.** `callServerTool` asks the host to run a server tool and returns its result.
6. **Connect last.** `connect()` performs the handshake, so assigning handlers first ensures the opening input and result notifications are caught.

```js
import { App } from "https://unpkg.com/@modelcontextprotocol/ext-apps@1.7.5/dist/src/app-with-deps.js";
const $ = (id) => document.getElementById(id);
const app = new App({ name: "Dice View", version: "1.0.0" });
let lastArgs = { sides: 6, count: 1 };
const show = ({ structuredContent: sc, content }) => {
  $("summary").textContent = sc ? sc.count + "d" + sc.sides + " → total " + sc.total : (content?.[0]?.text ?? "?");
  $("again").disabled = false;
};
app.ontoolinput = ({ arguments: args }) => { if (args) lastArgs = { ...lastArgs, ...args }; };
app.ontoolresult = show;
$("again").onclick = async () => show(await app.callServerTool({ name: "roll_dice", arguments: lastArgs }));
await app.connect();
```

The script expects an element with the ID `summary` and a **Roll again** button with the ID `again`, which repeats the roll with the stored arguments.